Choosing a high-impact research problem can be approached as a structured process. For scientists working with Claude, one skill provides that process: a systematic workflow that begins at initial ideation and continues through the execution of the project. The method draws on Fischbach et al., 2024, and Claude offers it as the Scientific Problem Selection skill.